**`client.beta.messages.tool_runner`**

`client.beta.messages.tool_runner` is the auto-looping tool runner of the Anthropic Ruby SDK, a beta feature. It executes tools automatically and continues the conversation, handling the tool execution loop for you. The call takes `model`, `max_tokens`, `messages` and `tools`, and chaining `each_message` processes the messages. In this example `Calculator` is an `Anthropic::BaseTool` subclass.

```ruby
tool = Calculator.new

client.beta.messages.tool_runner(
  model: "claude-sonnet-5-6",
  max_tokens: 1024,
  messages: [{role: "user", content: "What's 15 * 7?"}],
  tools: [tool]
).each_message { puts _1.content }
```